**Decision guide: where to find usage answers in Claude for Government**

The Analytics page in the organization admin portal serves organization owners who want to see how Claude is used and how quickly credits are going. Several nearby questions are answered elsewhere, so match the question to the place.

| Question | Where to go |
|---|---|
| What are our requests, tokens, spend, active users and credit balance over time? | Analytics page |
| Can I get these figures into a report? | CSV downloads on the Analytics page |
| Who used the most tokens in a given window? | **Top users** table on the Analytics page |
| What are those users' IDs and account statuses? | The top users CSV export |
| Who is beyond the top 100? | **Breakdown** tab (beta) or the Analytics API |
| How does a script read usage and estimated cost? | Analytics API |
| How near is someone to their 5-hour or 7-day limit? | **Usage** bars on the Users page |
| How do usage records reach our own collector? | Compliance and telemetry |

The **Top users** table ranks people by tokens in the selected window and sums each person's usage across every product. It names up to 100 users, and a note states how many more are left unlisted. Downloading the file does not lift that cap: the CSV holds the same users, at most 100, with ID and account status added to the on-screen columns.

One rule affects people who changed organizations. Whatever they used before the move stays with the organization they left.